**The Claude for M365 crash metric**

The crash metric is one part of crash reporting in Claude for M365, Anthropic's add-in for Office. It goes to Anthropic and counts the errors that the add-in did not catch. The metric is labeled with the Office app and its platform, and it carries no identifiers. Crash log records are a separate part of crash reporting, with their own contents and sending conditions.